**Continue, and don't ask again** is an option in Claude Code's "This session belongs to another account" dialog, which appears when your sign-in changed after a conversation started. It keeps you in the original conversation on your current sign-in, and it reaches beyond that one session: your other sessions from the original sign-in can also share their history with your current account, with no dialog. Remove the `approvedAccountMoves` key from `~/.claude.json` to see the dialog again.